**How to restore Claude Code's connection to the API**

Follow these steps when Claude Code prints `Unable to connect to API` or a related line such as `Connection dropped (ECONNRESET)`. Intermittent failures get automatic retries. The usual causes are missing internet access, a VPN that blocks `api.anthropic.com`, and a required corporate proxy that was never configured.

1. **Probe the API host from the same shell.**

   ```bash
   curl -I https://api.anthropic.com
   ```

   In Windows PowerShell, name the executable so that the built-in `Invoke-WebRequest` alias doesn't run in its place:

   ```powershell
   curl.exe -I https://api.anthropic.com
   ```

2. **Configure the proxy.** Behind a corporate proxy, set `HTTPS_PROXY` before you launch Claude Code.

3. **Configure the gateway address.** If your traffic goes through an LLM gateway or relay, meaning a service that receives model requests in place of `api.anthropic.com`, set `ANTHROPIC_BASE_URL` to its address.

4. **Check tool search support.** When `ANTHROPIC_BASE_URL` already points at your gateway and every request ends in `Connection dropped`, confirm that the gateway and its upstream accept tool search fields. By default, Claude Code sends `defer_loading` tool fields and `tool_reference` blocks, along with the `anthropic-beta` header that enables them. Before v2.1.304, tool search stayed off behind a gateway unless you enabled it with `ENABLE_TOOL_SEARCH`.

5. **Review the firewall.** It must allow the hosts listed in Claude Code's network access requirements.